**Q: Am I right that the "time chart" in claude-tag-oncall is meant for a single thing, like one stuck deploy, and not for overall traffic?**

Yes. In the charts reference of Anthropic's claude-tag-oncall plugin, the time chart is for one subject that has an id and a timeline. A job, a build, a deploy, a stuck pipeline or a single slow request all qualify. It shows where that subject's wall-clock time went. The answer Claude gives is a verdict plus three kinds of chart: an overview, a set of zooms, and a final "where the time went" breakdown. A metric over time belongs in the volume graph, and traffic in versus out at a boundary belongs in the ingress/egress graph.